A web operations engineer hosts 150 skill files on an older server. The links open fine in his browser, yet some skills never show up for staff who use Claude in PowerPoint.

His organization deploys Claude for M365 through Microsoft Foundry, and a bootstrap endpoint (the service the add-in calls for configuration) returns a `skills` array whose entries point to files by `url`. Each `url` has to meet four conditions:

- It uses HTTPS.
- It does not redirect.
- It allows CORS for `https://pivot.claude.ai`.
- It downloads within 15 seconds, counting time spent waiting for a connection.

The add-in fetches up to 20 files at a time. Over HTTP/1.1 a browser opens about six connections to a host, so the remaining downloads queue, and that wait uses up their 15 seconds. He should serve a long list of skill files over HTTP/2.